**Code review found no issues** is a title that the **Claude Code Review** check run can carry on a pull request handled by Claude Code's Code Review feature. It means the review ran to completion and posted no findings. When the pull request was reviewed before, one more place is worth checking: look in the review body for a count of findings that the review omitted.